A household without a financial plan on file must not show a 0% probability of success in a prep document from the `/pre-meeting` skill, and the field must not disappear either. Both probability of success and goals carry the wording "not applicable — no plan on file", while net worth is still reported. This rule belongs to the plan snapshot, part of the pre-meeting template in Claude for Financial Advisors.